**How the built-in GitHub connector picks its proxy**

A platform engineer changed the company's proxy script at noon, but a colleague's GitHub lookups in Claude Desktop on 3P still take the old route.

The built-in GitHub connector's calls use the app proxy: the one from `egressProxyUrl` or `egressProxyPacUrl` if set (Claude Desktop 1.44121.1 or later), otherwise from the OS proxy settings. It is resolved when the app starts the connector's server, such as at launch or after a sign-in, so the colleague relaunches the app.

The proxy is resolved for the host that serves the GitHub API:

- `api.github.com`
- `api.<tenant>.ghe.com` for a tenant on `ghe.com`
- the GitHub Enterprise Server instance's own host

The engineer reviews the script's answer for that host. If the answer names only SOCKS proxies, the connector's server connects directly, so it must include a proxy that isn't SOCKS.